**We're new to the Claude API and a friend at another company says organization webhooks work for them. Does that mean they're live for everybody, us included?**

Not necessarily. Anthropic switches organization webhook endpoints on for each organization, so access at your friend's company says nothing about yours. Until the feature is on for your organization, a request to `DELETE /v1/organizations/webhooks/{webhook_endpoint_id}`, the method that deletes an organization webhook endpoint, returns `404`. That happens even when the request is otherwise correct and carries the required beta header, `anthropic-beta: webhooks-2026-10-07`.

Keep in mind too that organization webhook endpoints are a beta feature and are unavailable to any organization with HIPAA readiness enabled.